The policy editor won't take an individual address. A developer on a farm-equipment support bot is trying to add Anthropic's service accounts to `constraints/iam.allowedPolicyMemberDomains` in Google Cloud, but that constraint lists whole organizations only.

His goal is customer-owned storage, the part of Enterprise Frontier Safeguards (EFS, in beta) that keeps Sealed Safety Data in his company's bucket, and there are two ways forward.

He can enforce `constraints/iam.managed.allowedPolicyMembers` on this project, listing his own organization, Anthropic's seven EFS service accounts and the project's Cloud Storage service agent, and then override `constraints/iam.allowedPolicyMemberDomains`.

Alternatively, he can remove the domains constraint from the project, apply the Terraform setup file, and restore the constraint. This route recurs: any later apply that adds or replaces a grant requires the same remove, apply and restore sequence. Either way, a policy change can take up to 15 minutes to take effect.